**Fields of the Claude Tag custom connector form**

The custom connector form in Claude Tag, used to connect a service that isn't in the **Add a connector** list, has these fields:

* **Name**: a label for the connector, for example "Internal billing API"
* **Credential type**: the type matching how the API authenticates
* **Allowed websites**: the API's host
* **Path prefixes** (optional): URL paths that the credential is restricted to
* **Custom headers**: extra headers that the API requires beyond the credential, shown only for the Bearer credential type